**Worked example: predicting the thinking outcome in four Claude setups**

A team wants Claude to think before it answers and has four setups. Two terms are needed. Adaptive thinking (`"type": "adaptive"`) lets Claude determine whether and how much to think. Extended thinking means that Claude thinks against a token budget.

*Setup 1: Messages API, Claude Sonnet 5.5, with this field.*

```json
{"thinking": {"type": "adaptive"}}
```

Result: adaptive thinking. Claude Sonnet 5.5 accepts the value, and it also thinks adaptively when the `thinking` field is absent.

*Setup 2: the `"adaptive"` type sent through Claude's OpenAI SDK compatibility endpoint.*

Result: a 400 error. The value works for Claude Sonnet 5.5 on the Messages API, but the compatibility endpoint refuses it. The team has to check which values OpenAI SDK compatibility accepts before sending a thinking type there.

*Setup 3: a Claude Managed Agents agent on Claude Sonnet 5.5.*

Result: adaptive thinking, with nothing to send. An agent has no `thinking` field, and Managed Agents selects the mode itself.

*Setup 4: a Managed Agents agent on Claude Haiku 4.5, where the team hopes to double the thinking budget.*

Result: extended thinking with a budget that the team cannot change. Claude Haiku 4.5 is a Claude 4.5 model, and for those models Managed Agents uses a fixed budget. On the Messages API, the deprecated `"enabled"` type requires a `budget_tokens` value, but an agent has no `thinking` field to hold one.

Of the four, only setup 2 returns an error. In setups 3 and 4, Managed Agents makes the choice, and the agent's model determines which kind of thinking applies.